**Q: In my design doc, the fallback credit retry is the last box in the flow: attach the credit token, resend to the Claude API, done. Am I missing a branch?**

One branch is missing. A fallback credit retry relies on a credit token, and the Claude API may reject that token, so the flow needs a path for that outcome. Claude Platform's example "Recovering from a rejected fallback credit retry" fills it in by stepping down through simpler retries after the rejection. Add a note to that branch about server tools as well, since the example is built to recover without running them twice.